A ski resort publishes snow reports at `snow.example.com` and lift status at `lifts.example.com`. The developer of its trip assistant entered `example.com` in the environment's host list, expecting it to cover both, and session creation failed with a 400 error.

Claude Managed Agents (beta header `managed-agents-2026-04-01`) matches its two kinds of lists by different rules. An entry in a web tool's domain list, such as `allowed_domains` on `web_fetch`, includes its subdomains. An entry in `allowed_hosts`, the list used by a cloud environment with `limited` networking, matches exactly one host unless it begins with `*.`.

| `allowed_hosts` | Tool entry `snow.example.com` is within it? |
| --- | --- |
| `["example.com"]` | No |
| `["snow.example.com"]` | Yes |
| `["*.example.com"]` | Yes |

For this resort, `["*.example.com"]` takes in both tool entries at once. Listing `snow.example.com` and `lifts.example.com` individually works as well.